**Why an uncapped Managed Agents session cannot be capped again**

Suppose a Claude Managed Agents session has no spend limit, either because it started without one or because its limit was cleared with `budget=None` on `sessions.update`. No later update can give that session a cap. The rule behind this is that the session budget, part of the `managed-agents-2026-04-01` beta, can be attached only at the moment of `sessions.create`. A run that might need a ceiling should get its budget at creation and keep it, with the amount adjusted up or down instead of removed.